With one essay and three groups of tenth graders, a teacher wonders what each group will actually do differently if everyone reads the same thing.

The English language arts (ELA) reference of Anthropic's `k12-lesson-differentiation` skill maps its three tiers to a progression from supported access to independent analysis. All three use the grade-level text.

- **Below:** supported access leading to scaffolded production. Students use chunked reading, pre-taught vocabulary, annotation guides and sentence supports to reach the task.
- **At:** standard engagement. Students read the text and complete the task as designed.
- **Above:** independent analysis or synthesis. Students move beyond retrieval to author's craft, evaluation, cross-text connection or generative production.

The reference calls each of these a cognitive entry point. They belong to rule R3, which adjusts access to the text and leaves its complexity alone.